**The `awk` body extractor and `---` separators**

`awk '/^---$/{i++; next} i>=2'` is the command that plugin-dev's plugin-settings parsing guide uses to pull the markdown body out of a Claude Code plugin's `.claude/plugin-name.local.md` file. It counts `---` lines and prints the lines that follow the second one. According to the guide, it still works when the body contains its own `---` separator, because only the first two markers delimit the YAML frontmatter.

```bash
BODY=$(awk '/^---$/{i++; next} i>=2' "$FILE")
```